# How to run a listener on a schedule in the Claude Agent SDK email-agent demo

A listener in the email-agent demo (anthropics/claude-agent-sdk-demos) is a TypeScript file that exports a `config` and a `handler` and reacts to one event. Five events come from mailbox activity: `email_received`, `email_sent`, `email_starred`, `email_archived` and `email_labeled`. The sixth, `scheduled_time`, is driven by the clock and needs a cron scheduler.

**Step 1. Declare the event.** Set `event` to `"scheduled_time"` in the listener's config:

```typescript
export const config: ListenerConfig = {
  id: "daily_summary",
  name: "Daily Summary",
  enabled: true,
  event: "scheduled_time"
};
```

**Step 2. Keep the schedule outside the listener.** Cron expressions are stored separately, for example in a config file or a database, as `{ listenerId, cron }` mappings.

**Step 3. Start the scheduler.** The `CronScheduler` class lives in `ccsdk/cron-scheduler.ts` and is built on `node-cron`. Give it the `ListenersManager`, the object that loads and runs listeners, along with the mappings:

```typescript
const scheduler = new CronScheduler();
await scheduler.initialize(listenersManager, [
  { listenerId: "daily_summary", cron: "0 9 * * *" },
  { listenerId: "weekly_report", cron: "0 9 * * 1" }
]);
```

The expression `0 9 * * *` means 9am daily, and `0 9 * * 1` means 9am on Mondays. During `initialize`, the scheduler looks up each `listenerId` and creates a job only if that listener exists and its `config.event` is `"scheduled_time"`.

**Step 4. Know what a run sends.** Each time a job fires, the scheduler makes this call:

```typescript
await manager.checkEvent("scheduled_time", {
  timestamp: new Date(),
  cron: schedule.cron
});
```

**Step 5. Stop jobs when they are no longer wanted.** `scheduler.stopJob("weekly_report")` ends that one job, and `scheduler.stopAll()` ends every job.